Two engineers at a bike-share company each wrote a maintenance-dispatch loop in Python. One version picks out a single tool request per reply, the other walks through all of them, and they disagree about whether an extra request option belongs in the merged code.

Anthropic's tutorial on building a tool-using agent shows both designs on the Claude Messages API with `claude-opus-5-6`. Its loop that handles only the first `tool_use` block of a response sends this argument on every request, the initial one and each one inside the loop:

```python
tool_choice={"type": "auto", "disable_parallel_tool_use": True}
```

Its loop for parallel tool calls leaves `tool_choice` out altogether and processes every `tool_use` block in `response.content`. For the merge, the option follows the design: first-block-only code keeps the argument on each `client.messages.create` call, and code that iterates over all blocks omits it.